`high` is the default effort level on Claude Fable 5.2, one level above the `medium` default of Claude Opus 5.5. Effort controls how deeply the model thinks. A migrated request that omits `effort` still succeeds, so the shift is visible only as different cost, latency and results. Set `effort` explicitly, then re-run your effort sweep, a comparison of effort levels, on your own evals.